A data analyst wants Claude to look up tickets and row counts from Slack. He is tempted to give it an admin seat so that nothing gets blocked.

Claude Tag, which is Claude working in Slack channels on Team and Enterprise plans, uses its own account in each tool other than GitHub, and that account should have the narrowest role that covers the work, read-only where the tool offers it.

In the ticketing tool's member or user settings, he invites Claude's email address, such as `claude@yourcompany.example.com`, as he would a new teammate. He opens the invitation in Claude's inbox and completes the account, password included.

If a tool offers service accounts, he skips the email invitation. He creates a service account in the tool's admin settings and scopes it read-only or to the specific project.